# File access and the starting directory in Claude Code

The directory in which you launch Claude Code is its working directory, and it sets the initial boundary for file access. Consider a monorepo with `packages/api/`, `packages/web/` and `packages/shared/`. A session started in `packages/api/` can read and write the files inside that package. When a task crosses the package boundary, for instance a change to a shared type that both `api` and `web` import, you have to grant access to the sibling directory.

Two situations call for such a grant. One is launching from a subdirectory, as above. The other is a task that spans multiple checkouts, where the second directory is a repository checked out separately. Claude Code uses the same mechanism for both. A session launched from the repository root of a single large tree is the exception: every file is already accessible there, so no grant is necessary.

The setting that extends access beyond the working directory is `additionalDirectories`. It is nested under the `permissions` key of `.claude/settings.json`. This file, saved as `packages/api/.claude/settings.json`, names two sibling packages:

```json
{
  "permissions": {
    "additionalDirectories": [
      "../shared",
      "../web"
    ]
  }
}
```

Claude Code resolves a relative path in this list against the directory you start Claude from. For a session launched in `packages/api/`, `../shared` means `packages/shared/` and `../web` means `packages/web/`. Claude can then read and edit files in both siblings while it keeps working from the API package.